# Questions and answers: `SecurityPostureRetrieveResponse` in the Claude Compliance API

**What does this object represent?**
It is the response from the Claude Compliance API's security posture endpoint, and it shows an organization's security controls and their results at one moment. Its fields are `type`, `comments_status`, `controls`, `evaluated_at` and `organization_id`, with `type` always set to `"security_posture"`.

**Which moment does it describe?**
Look at `evaluated_at`. That string is in date-time format and gives the time at which every control was evaluated.

**How can I tell which organization a response belongs to?**
The `organization_id` string holds the organization's UUID.

**Could the list of controls come back with nothing in it?**
No. The `controls` array of objects, which holds the organization's controls, is never empty.

**A control I expected is not in the array. Did it pass?**
Its absence does not mean that. A control can have no entry, for example when it is about a feature that the organization cannot have, so a missing control is not a pass.

**What does `comments_status` tell me?**
It states whether attestation comments were read. Its values include `"available"`, `"not_enabled"` and `"not_permitted"`.

**Is the set of `comments_status` values fixed?**
It can grow, since more values can be added. A client that meets an unknown value should read it as `unavailable`.